A model gateway may receive calls at an address ending in `:streamRawPredict` or `-with-response-stream`, although the self-hosted Claude Managed Agents server's `inference.gateway.url` has neither ending. The server derives those addresses for streamed calls. The first replaces `:rawPredict` under the `vertex-raw-predict` format, and the configured URL should still end in `:rawPredict`. The second is added to the end of the URL under the `bedrock-invoke` format. Both occur with `inference.provider: gateway` when `inference.gateway.streaming` is turned on.